`connect-token` is the key that holds the connect token in the Kubernetes Secret for a Helm install of a Claude Enterprise MCP tunnel. If you create that Secret yourself, a replacement token goes into a new Secret. This command reads the token silently, creates the Secret, and has `kubectl` print its name:

```bash
(
  printf 'Connect token: '; read -rs TOKEN; echo
  [ -n "$TOKEN" ] && printf %s "$TOKEN" |
    kubectl -n mcp-tunnel create secret generic "tunnel-connect-$(date +%Y%m%d%H%M)" \
      --from-file=connect-token=/dev/stdin
)
```

Replace `mcp-tunnel` if your install has another install name.